An accountant at a small distribution company closes the books every month and is also asked, now and then, to show what happens to cash under different assumptions. Before adopting a tool for his AI agent, he wants to know which kinds of work it covers and what it runs on.

The Layerz: Financial Models plugin, listed in the Claude marketplace, provides five skills: first session, business plan, monthly close, scenarios and cash, and review and fix. Two of them, monthly close and scenarios and cash, match his recurring jobs by name. The five skills run on top of the hosted Layerz MCP server. Together they serve the plugin's purpose, which its listing describes as having an agent build budgets, forecasts, business plans and cash flow plans and keep them as live financial models.